**How to turn on fine-grained tool calling in the Claude API (Python)**

Fine-grained tool calling switches off the JSON validation that the Anthropic API normally applies to streamed tool arguments. Chunks then reach the application as soon as Claude generates them, with no buffering pauses between top-level keys. The cost is that nothing on the API side checks the JSON any longer, so the application must cope with invalid JSON itself.

**Step 1: Set the flag on the tool.** The setting belongs to an individual tool definition. Add `eager_input_streaming` with the value `True`. In this example, `save_article_schema` is the tool definition and `run_conversation` is the application's own function that sends the request:

```python
run_conversation(
    messages,
    tools=[{**save_article_schema, "eager_input_streaming": True}]
)
```

**Step 2: Pick out the tool-argument chunks.** While iterating over the stream, check for the type `"input_json"`. The `partial_json` property is the newest fragment, and `snapshot` is everything accumulated so far:

```python
for chunk in stream:
    if chunk.type == "input_json":
        print(chunk.partial_json)
        current_args = chunk.snapshot
```

**Step 3: Guard the parsing.** With validation disabled, the arguments might contain something like `"word_count": undefined` where a number belongs. Catch the decoding error so that the application handles the case gracefully:

```python
try:
    parsed_args = json.loads(chunk.snapshot)
except json.JSONDecodeError:
    print("Received invalid JSON, continuing...")
```

Step 3 is required whenever step 1 is applied, because the flag moves responsibility for invalid JSON from the API to the application's code.